# How to check a lazy-auth MCP server on localhost

Lazy authentication, also called mixed auth, lets Claude connect to an MCP server, list its tools and call public tools without sign-in. Sign-in is requested only when Claude calls a protected tool. These steps check that behavior locally on an example server where `list_products` is public and `get_my_orders` is protected. Substitute your own URL and tool names.

**1. Call the public tool with no `Authorization` header.** The `-i` flag prints the status line.

```bash
curl -si http://localhost:3000/mcp \
  -H 'Content-Type: application/json' \
  -H 'Accept: application/json, text/event-stream' \
  -d '{"jsonrpc":"2.0","id":1,"method":"tools/call","params":{"name":"list_products","arguments":{}}}'
```

Expect `200 OK`, the JSON-RPC tool result, and no `WWW-Authenticate` header.

**2. Repeat the request for the protected tool.** Change the body to:

```json
{"jsonrpc":"2.0","id":2,"method":"tools/call","params":{"name":"get_my_orders","arguments":{}}}
```

This time the correct answer is `401 Unauthorized` with a `WWW-Authenticate` header carrying `resource_metadata`. A `200` with `isError: true` shows that the server returned a tool error and did not fail the HTTP request.

**3. Connect a real Claude client.** Claude Code, installed and signed in, reaches a `localhost` server directly, so no tunnel is needed yet. From the server's project folder, run:

```bash
claude mcp add --transport http authtest http://localhost:3000/mcp
claude mcp list
```

The list prints `authtest: http://localhost:3000/mcp (HTTP) - ✔ Connected` without asking anyone to sign in, since connecting and listing tools never reach the server's authentication gate.

**4. Clean up.** After testing, run `claude mcp remove authtest`.